**Why a Claude response can hold only the earlier tool calls**

With strict tool use (`strict: true` on a tool), a Claude API response may keep its first tool calls while a later one and everything following it are missing. The omitted call didn't match its schema, so it was dropped together with subsequent calls. A streaming client may see that call's block never close. On models later than Claude 5.5, this pattern can accompany the stop reason `schema_enforcement_failed`.